**Tunnels API** is the area of the **Tunnels** page in claude.ai where a Claude Enterprise Owner finds **Manage keys** and revokes active Tunnels API keys. For a research preview MCP tunnel whose page says "Use connect tokens for this tunnel" or shows a **Beta token**, the Owner revokes each active key whenever any of four things could be exposed: a Tunnels API key, a cluster, a host, or an Owner's account. The revocation covers all active keys, including ones not suspected of leaking.